May 6, May 19 and June 10 are the dates that Anthropic set for three one-day developer events. The May 6 date belonged to San Francisco, the May 19 date to London, and the June 10 date to Tokyo. Together these three city events made up the schedule for Code with Claude, Anthropic's series for people building with AI.